Two hobbyists are building a role-playing game together. Rafael works in bash and Ingrid works in PowerShell. They have started a list of terminal commands, one for every die size in each shell, so that their agent can roll whatever they ask for.

One Agent Skill, a folder containing a `SKILL.md` file, replaces the list. The body of the `roll-dice` example skill gives the agent one command per shell, each with a `<sides>` placeholder:

```bash
echo $((RANDOM % <sides> + 1))
```

```powershell
Get-Random -Minimum 1 -Maximum (<sides> + 1)
```

The body tells the agent to replace `<sides>` with the number of sides in the user's request: 6 for a standard die, 20 for a d20. Each command generates a random number from 1 to that number of sides, so the request "Roll a d20" returns a number between 1 and 20.